The managing partner of a small firm reads a reassuring line in a legal tech vendor's contract: "we won't train on your data." She asks whether that sentence closes the matter.

It may not. The `vendor-ai-review` skill in Anthropic's claude-for-legal repository treats each handoff between layers of an AI vendor stack as a flow-down risk, the risk that a promise made at one layer never binds the companies beneath it. In the skill's numbering, the SaaS application she signs up for is layer 1 and the model provider is layer 3. A commitment at layer 1 means nothing if layer 3's terms say otherwise and layer 1 never flowed the commitment down.

The skill therefore has Claude review terms at each layer and search her contract for language that passes the no-training obligation on to the vendor's model providers and subprocessors.